**My `Bash(python*)` allow rule stopped working when I switched Claude Code to auto mode. Is it gone?**

Only temporarily. On entering auto mode, where a classifier model reviews actions for you, Claude Code drops broad allow rules that grant arbitrary code execution, including:

- Blanket `Bash(*)` or `PowerShell(*)`
- Wildcarded interpreters like `Bash(python*)`
- A wrapper followed only by a wildcard, like `Bash(timeout *)`
- Shell rules starting with a wildcard, like `Bash(* --version)`
- Some wildcarded paths, like `Bash($HOME/bin/*)` or `PowerShell(C:\tools\x.exe *)`
- Package-manager run commands
- `Agent` and `Monitor` allow rules

Narrow rules like `Bash(npm test)` stay in effect. Claude Code restores the dropped rules when you leave auto mode.